**How should I test an agent right after moving it from `coordinator` to `multiagent_20261001`? I planned to send another message in my current test session.**

Create a new session instead. In Claude Managed Agents, updating an agent's `multiagent` block to the `multiagent_20261001` type doesn't change sessions that already exist. A message in your current test session wouldn't exercise the new settings, such as the ability to start workflow runs or define subagents.

The order is: send the update with the whole block, create a session with the agent, and then describe the task in a `user.message`. Sessions created after the update use the new block. Multiagent orchestration is in beta and requires the `managed-agents-2026-04-01` header. The move isn't possible on Amazon Bedrock, where `coordinator` is the only accepted type.